The founder of a small marketing agency has been posting reminders asking staff not to click the thumbs icons in Claude. People forget, and new hires never see the old messages. She would rather switch the option off for everyone.

On a Claude Team or Enterprise plan, the Rate chats setting does this. It lets an organization disable its members' ability to submit feedback to Anthropic through the thumbs up/down button. A Primary Owner or Owner of the plan finds it under Organization settings > Data and Privacy.

As the agency's Primary Owner, she opens Organization settings, goes to Data and Privacy, and uses Rate chats to disable feedback. The setting matters because a thumbs rating causes Anthropic to store the entire related conversation for up to 5 years, and Anthropic may use that feedback to train its AI models.